**Urgent Claude Desktop releases and SSH hosts**

An urgent fix raises the stakes for administrators who preinstall programs on SSH hosts, because the Claude Desktop release carrying it may refuse the older copies. In general, any delay leaves a window in which updated devices have fixes, security ones among them, that the host may be missing. The window closes when the new programs are on the host. After an urgent release, immediately install that release's remote server and Claude Code.